**Does max_tokens cover only the final answer, or the thinking too?**

*I'm sizing `max_tokens` for Claude Sonnet 5.5 with extended thinking. My answers are short, so can I set it low?*

Size it for both. Claude's thinking tokens count towards `max_tokens`, so the reasoning and the final answer share that allowance. Thinking tokens also count towards the model's context window and towards your rate limits, and your input tokens plus `max_tokens` must fit within the context window.

Keep `max_tokens` generous even when the expected answer is brief. The Claude Cookbook's token counting example for this model uses `max_tokens=16000` for a prompt of 102 input tokens, for a total of 16102. If you set a very large `max_tokens` value, use streaming for the request.